**A few machines haven't sent a `retention_sweep` event lately. I was about to flag them all as broken, since I figured Claude Code's cleanup runs on a regular timer. Should I?**

Silence alone doesn't show a failure. `retention_sweep` is the OpenTelemetry event for Claude Code's cleanup of local data past `cleanupPeriodDays`, and a machine working as intended can go without one for reasons such as these:

- **Nobody started Claude Code.** No sweep runs, and the machine keeps its data until the next launch.
- **A session stayed open.** The sweep runs at most once per session, however long the session lasts.
- **A session ended early.** A sweep that hasn't finished when the session exits emits nothing.

A sweep that stops on an unexpected error emits nothing either, so a missing event doesn't confirm success.